**`run_deploy` with a 60-second sleep**

`run_deploy` imitates a deployment in the Python async tools tutorial for Claude Managed Agents (beta). Raising its sleep from 2 seconds to 60 gives the agent's release note draft time to arrive before the deploy result:

```python
def run_deploy(tool_input: dict[str, object]) -> str:
    time.sleep(60)
    if "branch" not in tool_input:
        raise ValueError("branch is required")
    return "Deployed to staging."
```

After the edit, run the program again with a new session.